**We may redeploy to this same cluster later. Could we leave the old credentials of the removed Claude Enterprise MCP tunnel install lying there?**

Delete them. The purpose of this last removal step is that a new install doesn't use the old certificate authority (CA) again.

Touch the departing install only, using its own cluster context and name on Helm or its own directory on Docker Compose. If you moved the CA to another Docker Compose host, check that it's on the new first host before deleting `data/`.

Backups follow a separate condition. Delete any backup of these credentials when no install uses the CA. While a remaining install or added host still uses it, that condition isn't met.